Hundreds of target-company contracts have landed in the data room, and the junior lawyer on the deal must compare them, pull out the problems that matter, and list the important agreements for disclosure.

Claude for Legal, from Anthropic, supports this diligence work with three commands in its corporate-legal plugin. `/corporate-legal:tabular-review` builds a table with one row per document and a citation in every cell. It writes a multi-sheet `.xlsx` file that includes a sources sheet. `/corporate-legal:diligence-issue-extraction` extracts issues from documents in the VDR (virtual data room), applying the house thresholds. `/corporate-legal:material-contract-schedule` builds the material contracts disclosure schedule.

The table, the issue list and the schedule are all drafts for attorney review, and the cell-level citations give the reviewing lawyer something to verify against.